# Glossary: names that come up when upgrading self-hosted Claude Managed Agents

These entries apply to upgrades to release 0.20.0.

**`ANTHROPIC_BASE_URL`, `ANTHROPIC_API_KEY`, `ANTHROPIC_AUTH_TOKEN`** (Docker Compose). Variables to unset in the terminal that runs Compose commands. If they remain set, Compose hands their values to the server, and the server makes model calls with them.

**`CHANGELOG.md`.** A file in the new archive. Read the entry for each release later than yours to find less common changes and security fixes that call for replacing keys. Its upgrade procedure is superseded by the one in Anthropic's upgrade documentation.

**`cma-server-db`** (Kubernetes). The Secret that holds the database password in a default install. Use that password to confirm that `pg_dump` can connect before upgrading.

**`compose.config.yaml`** (Docker Compose). The file for server settings.

**`COMPOSE_PROJECT_NAME`** (Docker Compose). The variable to export when the stack has a custom project name.

**"From" changes.** Groups of changes named for a starting release. Apply the group for your release and the groups for all later ones. Unless an item says otherwise, make them before the maintenance window and only in the new release's files, since the old release doesn't start with an unsupported setting.

**`keep-names.sh`** (Docker Compose). A script in the new archive's `compose/` directory that records the database and volume names in `.env`, so the new stack finds your data. Run it from the old Compose directory while the old stack is up, after extracting the archive and before copying `.env` and `compose.config.yaml` across. Resolve any failed command before editing the new files.

**`server.config`** (Kubernetes). The key in the server values file that holds server settings. Chart values go outside it.